The audience of the Claude Code ZDR documentation (`https://code.claude.com/docs/en/zero-data-retention`) is Claude Enterprise organizations and no one else. It details ZDR (zero data retention) for Claude Code on Claude Enterprise, including disabled features and how to request enablement. It does not describe Legacy ZDR for the Claude API, which is the arrangement that covers Claude Code when it runs on pay-as-you-go API keys from a Commercial organization.